A procurement specialist reads a subscription agreement that rolls over each year unless someone cancels in time. She asks whether any state law says how such a rollover must be announced.

Auto-renewal is one of the items in the jurisdiction delta check, a step in which Claude compares a contract's actual governing law with known divergences in enforceability. The check comes from the vendor-agreement-review skill in the commercial-legal plugin of Anthropic's claude-for-legal GitHub repository. The skill cites three sets of provisions as having specific consumer/B2B notice requirements:

- "CA GBL §17600-17606"
- NY GBL §527-a
- IL 815 ILCS 601

It adds that other states vary. These citations are the skill's own, and it tags the item `[jurisdiction — verify]`, so they need checking before anyone relies on them. The plugin describes every output as a draft for attorney review, not a legal conclusion.